`include_archived` is an optional Boolean argument on the `anthropic_beta_bedrock_memory_stores` data source, which belongs to the Anthropic Terraform provider (public beta) and lists memory stores. Its default is false, meaning that archived memory stores are absent from the results. Setting it to true puts archived stores into the returned `items` list as well.

```hcl
data "anthropic_beta_bedrock_memory_stores" "example" {
  include_archived = true
}
```